**Claude adds its own expand icon above MCP Apps, so I can delete my custom full-screen button, can't I?**

Keep it. The side panel isn't available in every organization or conversation. Where the panel isn't available, a view (one rendered instance of your MCP App's UI) opens full screen when it requests `fullscreen` from a click or key press inside the view, provided that Claude offers that mode. In this TypeScript, `app` is the MCP Apps SDK `App` instance and `expandButton` is your own button:

```ts
expandButton.addEventListener("click", async () => {
  await app.requestDisplayMode({ mode: "fullscreen" });
});
```

Show the button only when `hostContext.availableDisplayModes` includes `fullscreen`.